A consultant preparing a briefing on a drug trial wonders what happens when every repeat and spare caption has been removed from a forecast chapter and it is still too long. He worries that the main results table is next.

The sixth and last cutting step in the condense_part prompt of the Clinical Trial Forecast skill, in Anthropic's repository anthropics/life-sciences, covers this case:

```
6. If still over the ceiling, shorten the remaining subsections proportionally to their load, never the headline table.
```

The step applies only if the part remains over its word ceiling after the earlier steps, which include merging minor stages, deleting redundant material and compressing prose into bullets. Load comes from the prompt's ranking of where the forecast's uncertainty sits. Claude is told to shorten the remaining subsections according to that load and to leave the headline table alone.